Apple's Foundation Models provider protocol sets the limits of the Claude for Foundation Models Swift package, which is in beta. The package conforms Claude to the framework's `LanguageModel` protocol so that it can act as a server-side model. A Messages API capability appears in the package only when Apple's protocol can express it. Streaming, guided generation and tool calling work through `LanguageModelSession`. Capabilities that the protocol has no representation for, such as stop sequences or token counting, are left out.